An administrator of a third-party (3P) deployment who needed to provision Claude Desktop settings on Linux machines gained a way to do so on 2026-06-30, in v1.17377.1. The settings followed the schema already applied to macOS and Windows managed configuration and were validated against it. They went into a root-owned JSON file at the path `/etc/claude-desktop/managed-settings.json`.